# How to build a change log from `Edit` and `Bash` results (TypeScript Agent SDK)

An app built on the TypeScript Agent SDK can list an agent's file edits and git actions from two structured tool outputs, `FileEditOutput` and `BashOutput`. Both types come from `@anthropic-ai/claude-agent-sdk/sdk-tools`.

**1. Record each edit.** The `Edit` tool returns `FileEditOutput`, a structured diff. It gives you `filePath`, `oldString`, `newString`, `originalFile` (a string or null), `userModified` and `replaceAll`. The `structuredPatch` array holds hunks with `oldStart`, `oldLines`, `newStart`, `newLines` and `lines`. An optional `gitDiff` adds a `status` of `modified` or `added`, counts of `additions` and `deletions`, and the `patch` text.

**2. Record each git action.** The `Bash` tool's output has an optional `gitOperation` object with four optional members:

- `commit`: a `sha` and a `kind` of `committed`, `amended` or `cherry-picked`
- `push`: a `branch`
- `branch`: a `ref` and an `action` of `merged` or `rebased`
- `pr`: a `number`, an optional `url`, and an `action` of `created`, `edited`, `merged`, `commented`, `closed`, `reopened`, `ready`, `draft`, `auto-merge-enabled` or `auto-merge-disabled`

A `gh pr reopen` command is reported as `reopened`, which requires Agent SDK v0.3.234 or later.

**3. Allow for a missing commit branch.** Claude Code fills `gitOperation.commit.branch` from the branch named in git's commit summary line and leaves it out for a commit made on a detached HEAD. The field requires Agent SDK v0.3.227 or later.

```typescript
import type { BashOutput, FileEditOutput } from "@anthropic-ai/claude-agent-sdk/sdk-tools";

function logEdit(edit: FileEditOutput) {
  console.log(edit.filePath, `${edit.structuredPatch.length} hunks`, edit.gitDiff?.status);
}

function logGit(out: BashOutput) {
  const op = out.gitOperation;
  if (op?.commit) console.log(op.commit.kind, op.commit.sha, op.commit.branch ?? "(no branch reported)");
  if (op?.push) console.log("pushed", op.push.branch);
  if (op?.branch) console.log(op.branch.action, op.branch.ref);
  if (op?.pr) console.log(`PR #${op.pr.number}`, op.pr.action);
}
```